**Memory tool with context editing and compaction**

The memory tool, which lets Claude keep files across conversations on the Claude API, pairs with two features for managing long-running conversations. Context editing clears specific tool results, and it does so on the client. Compaction works on the server: when a conversation approaches the context window limit, it automatically summarizes the whole conversation. The two differ in location (client or server), in scope (selected tool results or the entire conversation) and in action (clearing or summarizing). The memory tool can be combined with either.